Adaptive thinking at a lower effort level is the remedy for a problem that Claude Opus 5 can have on the Claude API when thinking is off. In that state the model can put `<thinking>` and other internal tags into its reply, or write out a tool call as ordinary text. Such a call never runs, and later turns still carry it in the history. Replace `{"type": "disabled"}` with the setting below and reduce `output_config.effort`:

```json
"thinking": {"type": "adaptive"}
```